A QA engineer is about to read an automated review of a teammate's work and wants to know how the report is organized. For the `code-reviewer` agent in Anthropic's Feature Development Plugin, the README lists four kinds of output. Critical issues are those with confidence 75-100, and important issues are those with confidence 50-74. The report also gives specific fixes with file:line references and references to project guidelines. The same README separately describes the agent's confidence-based filtering as reporting only high-confidence issues of ≥80, so both sets of numbers appear in the plugin's documentation. This agent reviews code for bugs, quality issues and project conventions, and it runs automatically in Phase 6 of the `/feature-dev` workflow or manually after code is written.